**Billing review: execution time was charged, but Claude ran no code**

*Observation.* A support assistant built on the Claude API with `claude-sonnet-5-6` lists `code_execution_20250825`, the sandboxed code execution tool, in every request. Users often attach files. On many of those requests Claude answered without calling the tool, and the team still saw execution time accumulate.

*Cause.* Files included in a request are preloaded onto the tool's container. For that reason execution time is billed even when the tool is never called.

*The rule behind it.* These requests contained no web search or web fetch tool, so time-based billing applied. Under that rule the meter is execution time, kept separate from token usage, with a floor of 5 minutes.

*What the logs could show.* The team had logged only `input_tokens` and `output_tokens`. The same `usage` object also reports code execution under `server_tool_use`:

```json
{
  "usage": {
    "input_tokens": 105,
    "output_tokens": 239,
    "server_tool_use": {
      "code_execution_requests": 1
    }
  }
}
```

Recording `usage.server_tool_use.code_execution_requests` shows how much the tool is used. Whether a request carried files is worth recording too, since files trigger billing without a call.

*A contrasting case.* The team's research endpoint includes `web_fetch_20260209` in its requests. Code execution adds nothing to that endpoint's bill. When `web_search_20260209` or `web_fetch_20260209`, or a later version of either, is in a request, code execution calls cost nothing beyond standard input and output tokens. The version matters: the free treatment starts at those `20260209` tool types.